**Q: I'm on Pro and hit my limit in Claude Code in the middle of a project. Is waiting really my only choice?**

Waiting for the limits to reset is one of four options for Pro plan users. The other three keep you working:

- **Upgrade to Max.** Consider this if you hit limits consistently and need more capacity for larger repositories.
- **Enable usage credits.** They let you continue using Claude on your Pro plan after reaching either the five-hour session limit or the weekly limit.
- **Switch to a Claude Console account.** Purchase API usage credits there for intensive coding sprints. API credit usage in Claude Code is billed at standard API rates, distinct from Pro plan pricing.